**The box hosting my shell session has a desktop installed, so Claude can open graphical programs there, right?**

No. A session for the Claude bash tool is command-line only and does not support GUI (graphical user interface) applications. The exchange is built on text: Claude names a command in a `tool_use` block, your application runs it in its bash session, and the output returns in a `tool_result` block.

Plan the work around commands that print a result and exit. To check resources, `df -h && free -m` reports disk and memory, and `ps aux | grep python` lists Python processes. Terminal programs that wait for input on stdin, such as `vim` or `less`, are also unsupported.